Hard-coded in a news-monitoring dashboard is a small table of token rates that a former teammate copied from a blog post. The dashboard's estimates of Claude API spend no longer match the invoices, and the table has no rows for Claude Haiku 5.5 or Claude Fable 5.2.

Current per-token prices for every Claude model are published on the Pricing page of the Claude Platform documentation, at platform.claude.com/docs/en/about-claude/pricing. The developer should rebuild the table from there, with one row for each model the dashboard calls.

The old table also uses one prompt caching rate for everything, which is wrong: the price of a cache read differs by model, so no single figure holds for all of them. Per-token prices are the input for estimates. For deciding between models, Anthropic advises comparing cost per completed task.